**How to report a security vulnerability in Claude Code**

Reporting a vulnerability to Anthropic means filling in a web form. Suppose a developer notices a security flaw while working with Claude Code and wants Anthropic to hear about it. The developer visits `https://hackerone.com/4f1f16ba-10d3-4d09-9ecc-c721aad90f24/embedded_submissions/new` and files the report on that page. This URL leads to the form that Anthropic keeps on HackerOne, the service that its security program runs through.